The owner of a five-person analytics shop, Kwame, wants the simplest way to keep Claude working on a server after laptops close, and considers one fixed key for everybody.

In a Claude Desktop SSH remote session, where the Claude Code engine runs on the host, a static API key or bearer token can carry a turn (Claude's work until it finishes responding) through a disconnect, if the provider supports one on a remote host. The key works until the provider or gateway stops accepting it.

Everyone who receives the same configuration uses the same key, so revoking it cuts off model requests for all of them. A copy taken from a host keeps working until the key expires or Kwame revokes it. A longer-lived token from a credential helper is the preferred option, because it still expires.